**Decision guide: choosing a deployment skill in the NVIDIA DOCA plugin**

The NVIDIA DOCA plugin, found in the Claude marketplace, provides skills for developing, deploying, operating, and debugging applications on BlueField DPUs and ConnectX networking devices. Three of its skills deal with deployment, and the right one depends on what is being put in place.

**Is the task to bring up the BlueField-3 platform itself?**
Choose doca-bf3-deployment. It handles day-1 platform bring-up for BlueField-3 (abbreviated BF3) by the classic RShim/BFB path. BFB is the BlueField bundle, and this path includes pushing that bundle to the DPU over RShim by running bfb-install from the host.

**Is the task to run a DOCA-linked binary directly on the hardware?**
Choose doca-bare-metal-deployment. Its defining condition is that the binary runs with no container and no kubelet. Two placements are covered:

1. The binary runs on host x86, with a BlueField NIC connected over PCIe.
2. The binary runs bare-metal on BlueField Arm.

**Is the task to deploy or operate runtime security on the BlueField?**
Choose doca-argus. It is for deploying or operating the DOCA Argus Service, a packaged container on the BlueField side that provides runtime security. The service watches both the BlueField and its attached host for suspicious activity.

The object being deployed separates the three cases. With doca-bf3-deployment it is a BlueField bundle sent to the DPU. With doca-bare-metal-deployment it is a binary that runs without a container. With doca-argus it is the Argus Service, which is itself packaged as a container.